**I'm setting up a `ConfigChange` hook in Claude Code. Does it fire for every settings change, including policy our admins push out?**

Not for every change. Claude Code runs the `ConfigChange` hook when a settings file is edited directly. It does not run the hook for managed settings, the ones your organization deploys, when they arrive from MDM or from the claude.ai console.

Policy delivered through those two channels also follows different timing: it reaches a running session on a schedule instead of on save. A `ConfigChange` hook will therefore see direct file edits, but you can't rely on it to tell you that MDM or the claude.ai console delivered new managed settings.